Setting precedence on a self-hosted Claude Managed Agents server has three levels. An environment variable wins over the YAML settings file, and the settings file wins over the default. Each setting has a key, while most settings, though not all, have a variable too. For example, `server.addr` defaults to `127.0.0.1:8400`, a value in the file replaces that default, and `CMA_SERVER__ADDR` replaces the file's value.